After updating Claude Desktop on his Windows PC, a grant writer named Yusuf sees Cowork blame a Windows update for being unable to open his folders. He had hoped that the new app version would be the cure, yet his files remain out of reach.

The message is working as designed. Claude Desktop v1.52386.0 (2026-09-10) changed what happened on Windows PCs where a Windows update released September 8, 2026 prevented Claude's workspace from reaching files. The app named that cause instead of deleting and reinstalling the workspace. This change did not fix the underlying problem, and the workspace still couldn't reach files on those PCs. The fix came from Microsoft, and the issue was resolved on September 14, 2026. Yusuf needs to install the latest Windows update and restart the PC.